A developer on a school timetable project has seen Claude build slide decks on claude.ai with no setup and expects the same ready-made help inside Claude Code. That expectation doesn't hold. The claude.ai behavior comes from Anthropic's pre-built Agent Skills, packaged instructions and resources for document tasks, and the pre-built PowerPoint, Excel, Word and PDF Skills are not available in Claude Code.

What Claude Code does support is custom Skills, the ones you write yourself. The developer can create a directory containing a `SKILL.md` file with the project's own guidance, put it in `.claude/skills/`, and Claude will discover and use it automatically. When the pre-built document Skills themselves are the goal, they are offered on claude.ai and on the Claude API, where the PowerPoint one is referenced by the `skill_id` `pptx`.